A language-tutoring app ran its lesson-building agent on its own servers without trouble until the team gave the agent saved notes about each course. Now those sessions fail as soon as the worker claims them.

Check whether the handler receives the work item's `secret`. In a Claude Managed Agents self-hosted sandbox, your worker executes tools for items claimed from Anthropic's queue, and each item's `secret` is a per-session credential. It lets the worker mount the session's memory stores, whose contents Anthropic stores and copies into your sandbox. Without it, sessions with memory stores fail at claim time, so always pass it. In Python:

```python
await client.beta.environments.work.worker(workdir="/workspace").handle_item(
    work_id=work.id,
    environment_id=environment_id,
    session_id=work.data.id,
    environment_key=environment_key,
    work_secret=work.secret,
)
```

The TypeScript `handleItem` takes `workSecret: work.secret`, and the Go `HandleItem` takes `WorkSecret: item.Secret`. Never log the value.